**`principals` and `organization_principals` in Anthropic's sample Claude Tag gateway**

`principals` lists the token subjects that Anthropic's Python sample Claude Tag gateway accepts, and by default it accepts no others. An unlisted agent (Claude's identity in one Slack channel) gets 403, and the sample logs its full subject. Add a logged subject only if it starts with your **Subject prefix**, `wimse://identity.anthropic.com/org/<your organization ID>/agent/`, and remove any listed subject that doesn't. An `organization_principals` entry keyed by that prefix accepts every agent in your organization instead. The control subject, the connection check's test identity, needs its exact `principals` entry either way.